A missing vault, an archived environment and a rate limit can each stop a cron-fired run in Claude Managed Agents (beta) before any session exists. The deployment run, which is the `drun_` record written for each trigger attempt, tells these cases apart. It shows `vault_not_found_error`, `environment_archived_error` or `session_rate_limited_error` respectively. Further possibilities include `vault_archived_error`, `agent_archived_error` and `unknown_error`. The field that holds the value is `error.type`, as in this excerpt from a failed run:

```json
{
  "type": "deployment_run",
  "session_id": null,
  "error": { "type": "environment_archived_error", "message": "environment `env_01abc` is archived" }
}
```